A `bundle_repositories` response from the Claude Tag API (beta, Claude Enterprise organizations only) reports two fields for a Bundle: `repositories`, where Claude has write access, and `read_only_repositories`, where Claude can only read. A Bundle can give Claude GitHub access wherever it is attached in Slack. These fields don't add up to a full audit of that access. A response like the following one can come from a Bundle that still holds access the lists omit, for example to a personal account's repositories:

```json
{
  "type": "bundle_repositories",
  "bundle_id": "capp_011CZkZjLP1cWxj5EtMmdgbq",
  "repositories": [],
  "read_only_repositories": []
}
```